`This session was started by another session` is a refusal to run from one of Claude Code's pull request commands, and the fix is to use a session that you launched yourself. A related refusal, `Nothing started. /ship starts only from a line that you type`, is solved by entering the command yourself at the Claude Code prompt. Both conditions apply to `/ship`, which opens a pull request, and to `/steward`, which has Claude keep working on an open one.